`CLAUDE_ENVIRONMENT_ID` in `.env` is still honored by `start.sh` in the `docker/` and `docker-memory/` self-hosted sandbox demos of anthropics/claude-quickstarts. Users who set these up earlier with `agents/setup.sh` and have `CLAUDE_*_ID` lines therefore keep a working environment and key. However, `ant apply` can't adopt those resources. The user either keeps using them, reading the agent and store IDs from `.env` for `sessions create`, or archives them in the Console, runs `ant apply .` fresh, and mints a key for the new environment.